**Failed Auto mode turns on outdated devices**

Turns in Auto mode can start failing on devices with an older Claude Desktop once Claude Code's built-in safety check ends on February 16, 2027. To prevent this in a Claude Desktop on 3P deployment with the Claude API, finish updating ahead of that date. Begin with any SSH hosts where you install Claude Code yourself, then update all devices. The version to reach is 19.9903.1 or later.